**Q: I remember the FDA protocol template in anthropics/healthcare suggesting three phone calls and then a certified letter before calling someone lost. Do I have that right?**

Yes, with qualifiers, and it is customizable example text in Section 7.3 of the clinical-trial-protocol skill's template. Before a participant is deemed lost to follow-up, the investigator or designee makes every effort to regain contact: "where possible, 3 telephone calls and, if necessary, a certified letter to the participant's last known mailing address or local equivalent methods." These attempts should be documented in the participant's medical record or study file. If the person still cannot be reached, the example counts them as withdrawn from the study, with lost to follow-up as the primary reason.